A solutions architect at a consulting firm has been asked to list, on one slide, what a client would get by running its AI agents in production with Anthropic's models on Google's cloud. The client's earlier agents never left the demo stage, so the slide has to name concrete ingredients.

Anthropic names three for Claude on Google Cloud, its offering for running Claude models on Google Cloud. The first is Claude's frontier performance. The second is MCP support. The third is Google Cloud's platform, which Anthropic calls comprehensive. Anthropic says that teams can deploy powerful agents in production by using these three together, and it places the claim under the heading "Build intelligent agents." The architect can put the three items on the slide and mark them as Anthropic's description of the offering.